**If I remember correctly, Anthropic's Zero Trust framework for agents comes in three levels rather than one fixed standard. Do I have that right?**

You do. The "Zero Trust for AI agents" guide that Anthropic published on May 27, 2026 presents a three-tier Zero Trust framework. Its tiers are named Foundation, Advanced, and Optimized, and they are mapped to an organization's maturity and its risk tolerance. Zero Trust here means trusting nothing, verifying everything, and assuming breach has already occurred, and the tiered architecture applies that approach to deploying autonomous AI agents in the enterprise.